Claude 101 is a course on Claude Academy, presented by the education team at Anthropic, the company that makes the AI assistant Claude. It teaches three things: what Claude is, what Claude can do, and how to collaborate with it effectively. The collaboration it covers can happen directly in Claude or inside the tools a learner already uses.